Suppose a Claude Code session starts by showing a board of whose move each item is. Later the user mentions a task by name and its record appears, and a turn that ends without recording the session's work gets handed back. These behaviours come from the hooks of Baton, a Claude marketplace plugin that provides persistent memory so that tasks, decisions and next steps survive between sessions.